Raising a Claude organization's overall rate limits isn't something the Rate Limits API can do: higher organization limits must be requested. Adjusting a single workspace is different. You can add, change, or remove its overrides for a rate limit group from code, allowing about an hour for the new values to apply. The lower of the override and the organization limit is what gets enforced. The call for this is Set Workspace Rate Limits, which Claude Platform on AWS doesn't offer.